`option.WithStreamIdleTimeout()` controls how long the Anthropic Go SDK tolerates silence on a Claude API stream that has already started. Without the option, such a stream fails after 5 minutes with no data. The option can be passed to the client or to an individual request, and a value of `0` means no limit. This client turns the idle limit off:

```go
client := anthropic.NewClient(
	option.WithStreamIdleTimeout(0),
)
```